Supporting junior members of an asset management team was the purpose of an AI-enabled tool under development in September 2023. It was being built with Anthropic's Claude, accessed through Amazon Bedrock, a fully managed service for Amazon Web Services customers. Anthropic reported the work on September 28, 2023, identifying the firm as Bridgewater Associates and the tool as its Investment Analyst Assistant.